From v2.1.341 onward, Claude Code keeps most of `~/.ssh` out of view of sandboxed shell commands unless you open it, which can make Git over SSH fail under Bash sandboxing. Git needs two things from that folder: your key file, and `~/.ssh/config` if you have one. Exposing the key has a cost, because every sandboxed command gains the ability to read it. Both paths go in `~/.claude/settings.json`, under `sandbox.filesystem.allowRead`. Finish by checking what you have in `sandbox.filesystem.denyRead` and `sandbox.credentials`, to be sure the key can actually be read.